`MEDIA_PAYLOAD_TYPE`, the codec enum in Zoom RTMS, has three values for video and screen share, and the frame rate (fps) decides which apply. The RTMS data types reference in the Zoom plugin for Claude (anthropics/knowledge-work-plugins) assigns `JPG` and `PNG` to rates of 5 fps or lower and `H264` to rates above 5 fps:

```
5  JPG    Video/Share - when fps <= 5
6  PNG    Video/Share - when fps <= 5
7  H264   Video/Share - when fps > 5
```